Getting a Claude apps gateway to log spend per team starts with a short label, such as `team`, which only Claude Code and the gateway exchange. Gateway replicas and developer machines must be on Claude Code v2.1.327 or later. Adding the label can have a side effect: when it creates the first `admin:` block in `gateway.yaml`, spend tracking switches on at redeploy and developers' spend shows up in `/usage`. The label goes under `admin:` in the `billing_group_tag` key, followed by a redeploy.

```yaml
admin:
  billing_group_tag: team
```